**The 20-item page limit and whether responses carry `content`**

At most 20 items per page come back from a list operation in the beta Memories API for Claude Managed Agents memory stores when the view is `"full"`. Lists default to the other value, `"basic"`, as do create and update operations, while retrieve operations default to `"full"`. The choice controls whether each `memory` or `memory_version` returned carries its `content`. The type holding these two values is `BetaManagedAgentsMemoryView`.